**Why single out `end_turn` among the idle reasons?**

*Curious more than stuck. With dynamic workflows in Claude Managed Agents (beta), everyone checks for that one stop reason. What makes it special?*

It comes with an ordering guarantee. When a workflow run ends, the server sends the agent an ending notice and the agent takes a turn on it. The session holds back any `session.status_idle` with `stop_reason` `end_turn` until the agent has read that notice, so seeing one tells you the notice was read.

Idles with `requires_action`, `budget_reached` or `retries_exhausted` say nothing about the notice either way. Two caveats remain for `end_turn`: it signals completion only when no run is open, and an idle your own request caused, such as an interrupt, doesn't count if a run ended since the last idle that did.